`artifactsDesignEnabled` ("Allow Design") and `artifactsSlidesEnabled` ("Allow Slides") are boolean managed-configuration keys in Claude Desktop on 3P (third-party mode), both available since version 4.16336.0. The first lets users make new designs and the second lets them make new slide decks, in each case while Artifacts (`artifactsEnabled`) is on. With either key off, users can still open and change existing designs or decks of that kind.